`class_uid` `3004` and `category_uid` `3` are constants on every event mapped from the Anthropic Compliance API activity `org_security_control_attestation_updated`. In Open Cybersecurity Schema Framework (OCSF) 1.6.0, they stand for the Entity Management class and the Identity & Access Management category. Events of this class report an operation on a managed entity, and for this Security posture activity the entity is the organization's attestation for a security control.

```json
{
  "class_uid": 3004,
  "category_uid": 3
}
```